**"Order 240 filters" versus "USD 888"**

A business owner cannot make a decision from "Order 240 filters" but can from "USD 888," because what owners decide about is cash. A buy list of quantities with no cost column therefore counts as a mistake. The good version has each line costed, each vendor subtotaled, and the total given ahead of the request for approval. Claude receives this instruction from the inventory-planner skill in Anthropic's small-business plugin.